A sailing club's regatta-briefing writer is ready to deploy on Amazon EKS, but nothing yet gives the pod a token meant for Anthropic. Claude API Workload Identity Federation (WIF) can exchange a Kubernetes-projected service-account token for access. Anthropic's example uses a ServiceAccount and a Pod, both named `inference-worker` in namespace `inference` (environment variables are omitted here):

```yaml
apiVersion: v1
kind: ServiceAccount
metadata:
  name: inference-worker
  namespace: inference
  annotations:
    eks.amazonaws.com/role-arn: arn:aws:iam::123456789012:role/inference-worker
```

```yaml
apiVersion: v1
kind: Pod
metadata:
  name: inference-worker
  namespace: inference
spec:
  serviceAccountName: inference-worker
  volumes:
    - name: anthropic-token
      projected:
        sources:
          - serviceAccountToken:
              audience: https://api.anthropic.com
              expirationSeconds: 600
              path: token
  containers:
    - name: app
      image: your-registry/inference-worker:latest
      volumeMounts:
        - name: anthropic-token
          mountPath: /var/run/secrets/anthropic.com
          readOnly: true
```

The `anthropic-token` volume requests the Anthropic audience and a 600-second expiry. Its read-only mount puts the file at `/var/run/secrets/anthropic.com/token`. This approach requires an IAM OIDC provider enabled on the cluster.